**Q: Our finance person wants spend broken down per claude.ai Project. I thought the Java SDK's reports couldn't slice it that way?**

They can from version 3.20.0 of the Anthropic Java SDK, released on 2026-12-10. That version added filtering and grouping by claude.ai Project to the usage and cost reports. It also added filtering and grouping by Project tag to the same reports, along with support for Project tags in the Admin API. You can therefore break down usage or cost by an individual Project or by a Project tag.

One other change shipped in 3.20.0: beta telemetry destinations gained `delivery_health.traces`.